A team is writing its own HTTP client for a logistics planner instead of using an SDK. Their parser handles ordinary text, but it breaks on reasoning output when an event arrives with a long opaque string and no readable text.

That event belongs to a thinking block, the part of a Claude Messages API reply that holds Claude's reasoning. The block opens with a `content_block_start` in which both `thinking` and `signature` are empty:

```sse
event: content_block_start
data: {"type": "content_block_start", "index": 0, "content_block": {"type": "thinking", "thinking": "", "signature": ""}}
```

Next come `content_block_delta` events of type `thinking_delta`, which carry text for the `thinking` field. A `signature_delta` follows with the opaque string, the signature that the API uses to verify the block's integrity. Finally, `content_block_stop` closes the block. The parser needs a branch for each delta type, reading `delta.thinking` from one and `delta.signature` from the other.